A small agency's owner pays the Cloudflare invoice and asks her developer a plain question: who, exactly, can cause these agent containers to start and add to the bill?

For the Cloudflare Containers demo in anthropics/claude-quickstarts, the answer is anyone who can create a session in the workspace with the demo's `environment_id`. That ID names the self-hosted environment, the work queue that the deployed Cloudflare Worker drains. The Worker starts one container for every session it claims from that queue, and those containers run on the deployer's Cloudflare account, so each such session lands on her bill.

The demo's README states the rule directly: "The environment is the unit of trust." To answer her, the developer lists everyone able to create sessions in that workspace with that environment.